**Sorting citations when location formats differ**

Claude API citations describe their location differently depending on the document: plain text documents use a char location format, PDFs a page location format, and custom content documents a content block location format. To put a text block's citations in order regardless of format, Python code can look for whichever start field is present and treat a citation without one as position 0. The Claude Cookbook does this in a function named `get_sort_key`, which it hands to `sorted(content.citations, key=get_sort_key)`. An equivalent version:

```python
def get_sort_key(citation):
    for field in ("start_char_index", "start_page_number", "start_block_index"):
        if hasattr(citation, field):
            return getattr(citation, field)
    return 0
```